**People call the context window Claude's "working memory". Memory of what, precisely?**

The term covers all the text that a Claude model can reference while it generates a response. On the Claude API, that means what your request contains, such as the system prompt, tool definitions and conversation history, plus the response being generated, which is itself part of the window. It is a different thing from the large corpus of data the model was trained on. The window starts empty, fills as each turn's input and output are added, and holds up to 1M tokens depending on the model.